A test-infrastructure developer starts a browser for every MCP tool her pipeline checks, although only some tools come with an interface. She would like to know ahead of time, and without running the tool. The MCP Inspector CLI's `--app-info` flag reports whether a tool ships an MCP App UI, covering its `ui://` resource, CSP and permissions, and it does so without calling the tool:

```bash
mcp-inspector --cli <server> --method tools/call --tool-name my_tool --app-info
# {"hasApp":true,"toolName":"my_tool","resourceUri":"ui://...","csp":{...},"permissions":{...}}
```

`<server>` is her server target. The single JSON line lets the pipeline read `hasApp` and decide on a browser before invoking anything. A server that shows App tools only to clients claiming App support needs `--advertise-apps` as well, because the CLI doesn't claim that extension by default.